Managed deny rules in Claude Code stay in force even on a turn where the mod guarding the tool pool times out, since the engine is what applies them. In a timeout, the engine produces that turn's `tool.list` answer without the mod's hook and retries on the following turn. The mod concerned is sec-default, which ships inside Claude Code to keep an organization's tool policy away from plugins a person installs.